Google Cloud batch prediction jobs and resumption tokens don't combine on Claude Models on Google Cloud (Google managed). A resumption token is what Resumable Messages (beta, header `resumption-2026-10-08`) hands back so that a later request can continue a stopped turn. A request that is part of a batch prediction job is given no such token. It is also unable to send a token, so the job can neither produce one for later use nor continue a turn with one obtained earlier.